**A stale `previous_message_id` in application state**

An application that forgets to save the newest response `id` will send an older one in `previous_message_id` on its next turn. The Claude Messages API refuses this on a message thread (beta, header `message-threads-2026-08-12`), since a stored conversation moves forward from each `id` only once. What happens next depends on what the application holds. With the latest `id` in hand, it continues from there. Without it, because that response was never received, it sends the whole conversation with `"thread": {"type": "create"}`. The 400 carries the `error_code` `thread_already_continued`.